**One laptop or forty machines and a pipeline**

Jonas tried Claude Code on his own machine using his Google Cloud login, answering a few prompts. Now his manager wants it for forty engineers and in the CI pipeline. His first plan is a screenshot guide showing everyone which prompts to click through.

Claude Code has two setup paths for Google Cloud's Agent Platform (formerly Vertex AI). The login wizard, which Jonas used, is for signing in with your own Google Cloud credentials. Manual setup configures Agent Platform through environment variables instead of the wizard, which suits cases such as CI or a scripted enterprise rollout. For a deployment across a team, Jonas should use the manual setup steps, and he should pin the model versions before rolling Claude Code out.